# Worked example: why did the outcome evaluation stop?

A developer runs a Claude Managed Agents session on Amazon Bedrock (beta) and finds it idle with a deliverable that still looks incomplete. She fetches the event history with a SigV4-signed request for the `bedrock` service, including the version and beta headers:

```bash
curl https://bedrock.$AWS_REGION.amazonaws.com/anthropic/v1/sessions/$SESSION_ID/events \
    -H 'anthropic-version: 2026-10-21' \
    -H 'anthropic-beta: managed-agents-2026-04-01' \
    --aws-sigv4 "aws:amz:$AWS_REGION:bedrock" \
    --user "$AWS_ACCESS_KEY_ID:$AWS_SECRET_ACCESS_KEY" \
    -H "x-amz-security-token: $AWS_SESSION_TOKEN"
```

She finds three evaluation cycles, each a round of grading against the criteria. Every cycle has a `span.outcome_evaluation_start`, periodic heartbeats (`BetaManagedAgentsSpanOutcomeEvaluationOngoingEvent`) and a `span.outcome_evaluation_end`. The heartbeats exist to separate a running evaluation from a stuck one. All three end events share one `outc_` value in `outcome_id`, and each names its start event in `outcome_evaluation_start_id`.

| `iteration` | `result` |
|---|---|
| 0 | `needs_revision` |
| 1 | `needs_revision` |
| 2 | `max_iterations_reached` |

Because `iteration` is 0-indexed, the value 2 marks the third cycle. Its verdict says that the evaluation budget ran out while criteria were still unmet. One more turn appears after it, which is the final acknowledgment turn before the session goes idle, and no evaluation runs on it.

Other verdicts would have told different stories. `satisfied` would mean that the criteria were met before the session went idle. `failed` would mean that the grader judged the rubric inapplicable to the deliverables, and `interrupted` would mean that the user sent an interrupt mid-evaluation.

To learn what was lacking, she reads `explanation` on the two `needs_revision` events, which states the failing criteria and the reasons. Each event's `usage` totals the tokens of all grader model requests in its cycle.